A robotics researcher wants Claude to look something up, act on it, and check what changed, with her own code controlling each step. Her colleague, automating a routine reporting chore, asks whether he should follow the same route.

With the Claude API alone, making Claude an agent meant building your own loop: ask the model what to do, run the tool, feed the result back, and repeat. The developer was also responsible for building and deploying the agent scaffolding, which may need tuning as models evolve.

Anthropic's Applied AI team separates the two cases. For agents that require full customization, like the researcher's, it says this approach makes sense. For agentic workloads that are more predictable and less complex, like the reporting chore, it says optimizing harnesses as models and products evolved became tedious.